**Q: I've signed in to Anthropic's Verification Portal, but I can't work out how to connect our cloud account for the Cyber Verification Program. Where do I click?**

Linking for the Cyber Verification Program (CVP) starts on the Linked accounts page:

1. Open Linked accounts at portal.anthropic.com/linked-accounts, select "Link account," and choose your provider.
2. Enter your account details and complete the setup step for that provider. AWS has you create a verification role, Google Cloud has you run a `gcloud` command, and Azure has you deploy a Claude model in Foundry and then run the commands shown.
3. Select "I've granted access," then "Verify."
4. From the Programs page, choose "Cyber Verification Program" and click "Apply."